**Can domain settings give web access for grading?**

No choice of domain list in Claude Managed Agents turns on web search or web fetch for grading. The `allowed_domains` and `blocked_domains` fields govern which hosts an agent's `web_search` and `web_fetch` tools can reach, but one component operates without both tools whatever those fields contain. That component is the grader used in outcome-driven sessions. Managed Agents is a beta API enabled with the `managed-agents-2026-04-01` header.